Three circumstances lead to a negative rating on a control in claude.ai Security posture. The setting may miss the value that Anthropic recommends. A person may have recorded a `control_failed` attestation, stating that the control is not in place. Or, in the response of the Compliance API endpoint for current results, an automatic control may carry a Completed attestation while its automatic check is failing, in which case the attestation does not lift the rating. The identifier returned in each of these circumstances is `failed`, shown as Failed.